A tool's administrator who is asked to issue a key for Claude may want to know who will use it and where it gets applied. The user is an agent managed by the organization. The injection point is a network proxy located outside the sandbox that the agent has. This is how the credential behind a Claude Tag connector is handled.